**Timeline of a first-time onboarding Commit in Tres Finance**

This timeline follows the first sample dialogue in tres-data-collection-commit, a skill in the TRES Finance plugin from the anthropics/claude-plugins-community repository. A Commit is the job that brings on-chain data into Tres Finance for wallets that have been uploaded.

1. **Request.** The user says, "I just uploaded my wallets. Collect the data."
2. **Org lookup.** Claude runs the `get_viewer` tool, which returns "Acme Labs".
3. **Mode.** Offered full data collection (transactions plus balances) or balances only, the user picks full.
4. **Scope.** Asked to choose between all wallets and specific wallets, the user picks all.
5. **Confirmation.** A summary of org, mode and wallets ends with "Shall I run it now?", and nothing is sent until the user agrees.
6. **Trigger.** No wallet IDs accompany the call:

```
triggerCommit(balancesOnly: false)
```

7. **Report.** The sample result includes the message "Commit enqueued for 12 wallets." and a Commit ID.
8. **Suggestion.** Claude recommends balance validation for when collection has finished.

Steps 2 through 7 make up the fixed order that the skill's examples share.

**Possible later additions, absent from v1.** After the trigger, a future version could optionally keep checking `internalAccount.status` until all targeted wallets showed `READY` again and `lastSyncedAt` was later than the trigger time. At that point it would notify the user that balance validation could safely begin. The skill pairs that idea with a guard in `tres-asset-balance-validation`, the validation skill, which would warn or decline to run whenever a commit was still underway.